**Prerelease checklist for a public client that offers signing in with Claude**

Use this list for an app that is a public client, meaning that it sends no client assertion.

- [ ] **The beta status is acknowledged.** Signing in with Claude is a Beta Service. Endpoints, parameters and behavior can change, and it might not suit production use.
- [ ] **The standards match your library.** The flow and ID token use OpenID Connect Core 1.0, and discovery uses OpenID Connect Discovery 1.0. Pushed authorization requests (PAR, defined in RFC 9126) are optional.
- [ ] **The verifier accepts the right algorithm.** The default is ES256, whereas OpenID Connect defaults to RS256. Accept RS256 only if the app is switched to it in the Claude Console.
- [ ] **No feature relies on forcing a fresh sign-in.** An app can't require one. This and the ES256 default are the two known exceptions to the standards.
- [ ] **Every requested scope is on in the Permissions tab.** A disallowed scope in a standard authorization request leaves the person on an error page with no redirect to the app. The PAR or token endpoint reports a disallowed scope as `invalid_scope`. Turn the scope on or stop requesting it.
- [ ] **The authorization URL is complete.** A missing or invalid parameter in a standard request also produces an error page with no redirect, and the fix belongs in your code.
- [ ] **Refreshes stay within approved scopes.** Asking for one that the person didn't approve returns `invalid_scope`. Leave out `scope`, or list approved scopes only.
- [ ] **Revocation sends only `client_id` and `token`.** Sign-in has no user profile, and its token response has no `connection_id`. Sending `connection_id` or `user_profile_id` returns `unauthorized_client`.